**`Custom output styles can't be selected over Remote Control or from a relayed message`**

Claude Code shows this command-line error when a request to select a custom output style arrives through a channel that isn't allowed to make that selection. The message names two such channels: a Remote Control connection and a relayed message. In both cases Claude Code does not apply the selection. The wording refers specifically to custom output styles.